# What a desktop extension is

A desktop extension is an installable package that runs a Model Context Protocol (MCP) server locally, on the same machine where the person uses Claude Desktop. Through that local server, Claude Desktop gains secure access to three kinds of things: resources on the machine, an organization's internal systems, and the user's personal tools. The server lives on the user's computer, so none of the complexity of remote infrastructure comes into it.

The local design shows up first at installation. A user adds an extension with one click inside Claude Desktop and has no dependencies to manage. A Node.js runtime is built in and included, and nobody has to provision cloud infrastructure before the extension can run. When an extension gets an update, it is distributed directly through the extension marketplace.

For organizations, desktop extensions are a way to deploy enterprise-grade MCP implementations with fine-grained admin controls. A company that wants Claude Desktop to work with its own systems can package an MCP server as an extension and have it run on each employee's device.

A student of the product should keep the two halves of the definition together. The extension is a package, which explains the one-click install and the marketplace updates. It runs an MCP server locally, which explains why it can reach local resources and internal systems without a hosted service in between.